Tax counsel, as described in the international-expansion skill of Anthropic's employment-legal plugin, is always required before a company's first hire in a foreign country. The skill assigns tax counsel three tasks. The first is the permanent establishment (PE) risk analysis. The second is determining whether a legal entity is required for tax purposes. The third is advising on how equity is treated for tax in that jurisdiction. Claude lists these tasks when it drafts the ask to tax counsel in Step 3.